Readers who meet a double exponential in a proof where a linear function would also work start to wonder what the heavier tool is hiding. To prevent that, Anthropic's math-olympiad skill tells the subagent that cleans up a verified proof to choose the linear function and, in general, to keep each tool only as strong as the claim it proves. The skill's Presentation Pass Prompt files this advice under the heading "Overkill".